**How to take a User out of an RBAC Group with the Claude API beta endpoints**

Suppose an organization wants a particular User to stop being a member of one of its RBAC Groups. The Claude API's beta organization endpoints offer a listing call and a removal call that fit this job.

1. Consider where the group came from. If an identity provider provisioned it, its source type is `"scim"`, and the API cannot modify its membership. The removal step below does not apply to such a group.

2. Look at the current membership. The List RBAC Group Members endpoint takes the group's identifier in the path and lists the members of that RBAC Group:

```
GET /v1/organizations/rbac_groups/{rbac_group_id}/members
```

3. Remove the User. The Remove RBAC Group Member endpoint uses the `DELETE` method, and its path holds two identifiers, `rbac_group_id` for the group and `user_id` for the User being removed:

```
DELETE /v1/organizations/rbac_groups/{rbac_group_id}/members/{user_id}
```

4. Call the listing endpoint from step 2 again to see the group's members after the change.

Notice that the two paths differ only at the end. Listing stops at `/members`, because it concerns the group as a whole, while removal appends `/{user_id}` to pick out the single User who leaves the group.